**Q: Before I print a class set, can you walk me through what's on the social studies worksheet that Claude's lesson-planning skill lays out?**

The `student_materials` document in Anthropic's `k12-lesson-plan-creation` skill has four parts: a student-task callout with the supporting question, the two sources, the analysis questions, and the exit ticket. Each question is grouped with an answer box, a page break follows the questions, and the exit ticket gets an answer box of about 180pt.

```
sections:
  "Supporting question"    callout(student-task) from_shared:supporting_question
  "Sources"                from_shared:source_a ; from_shared:source_b
  "Analyze the sources"    for each question k:
                             group[ {type: from_shared, key: qk, label: "k"},
                                    answer_box ]
                           page_break
  "Make your claim"        group[ from_shared:exit_ticket, answer_box ~180pt ]
```